`WebVideoSDK` is the global that the CDN build of the Zoom Video SDK for web exports; it does not export `ZoomVideo`. As a result, `ZoomVideo.createClient()` fails with the CDN unless the code first assigns `WebVideoSDK.default` to that name. With NPM, `ZoomVideo` comes from importing `@zoom/videosdk`. The Zoom plugin's troubleshooting guide shows the two alternatives side by side.

```javascript
// NPM
import ZoomVideo from '@zoom/videosdk';

// CDN
const ZoomVideo = WebVideoSDK.default;  // Note: .default!

const client = ZoomVideo.createClient();
```